With the expiry date approaching, a developer at an around-the-clock taxi dispatch service is trying to book a maintenance window. She expects that replacing the certificate on Claude's connection to the fleet system means restarting it.

On an MCP tunnel in Claude Enterprise that uses your own certificates, the proxy loads a renewed server certificate with no restart. Renewal is due before the expiry date, and it is also the way to add a hostname. It has four steps:

1. Issue a new `tls.crt` and `tls.key` from your certificate authority (CA) that meet the server certificate requirements.
2. Check the new certificate, and continue only if it passes.
3. Write both files to each install.
4. Confirm that the proxy loaded it: the `mcp-proxy` log on each install shows `TLS certificate reloaded` within 2 minutes.